# Migration walkthrough: turning repeated Messages calls into one Message Batch

Suppose a TypeScript script translates product names by calling `client.messages.create()` once per name. The Anthropic TypeScript SDK (`@anthropic-ai/sdk`) can submit those calls together as a Message Batch, which is an array of requests that is processed and then read back. Everything for batch processing sits under `client.messages.batches`: `create()` submits the batch, and `results()` reads the output afterwards.

**What carries over.** The request body needs no rewriting. Whatever object went to the Messages API becomes the `params` of one entry in the `requests` array.

**What is new.** Every entry also needs a `custom_id`, an identifier that sits beside `params`.

```typescript
import Anthropic from "@anthropic-ai/sdk";

const client = new Anthropic();
const names = ["Garden hose", "Desk lamp"];

const batch = await client.messages.batches.create({
  requests: names.map((name, i) => ({
    custom_id: `name-${i}`,
    params: {
      model: "claude-opus-5-6",
      max_tokens: 1024,
      messages: [{ role: "user", content: `Translate into French: ${name}` }]
    }
  }))
});
```

**What changes most.** The old script read each message as soon as its call returned. With a batch, reading is a second step that belongs after processing. The signal is the batch's `processing_status` field, and the value to look for is `'ended'`. From then on, passing the batch's ID to `results()` yields entries that a `for await` loop can walk through:

```typescript
const results = await client.messages.batches.results(batch.id);
for await (const entry of results) {
  if (entry.result.type === "succeeded") {
    console.log(entry.result.message.content);
  }
}
```

The message now lives at `entry.result.message`, and the loop reads it only after confirming that `entry.result.type` is `"succeeded"`.